**Why an uploaded file is called `unnamed` or has lost its folder path**

A file uploaded to the Claude API may turn up with a name starting `unnamed`. That happens when the form part sent to `POST /v1/files` had no `filename`, or had an empty one. The replacement name is the word `unnamed` followed by the extension for the stored `mime_type`, provided the extension is known. A related rule explains missing directories: everything before the last path component is dropped. Both behaviors belong to the Upload File endpoint's handling of the `filename` on its `file` part.